A developer at a property-management firm notices that the job summarizing old maintenance reports takes hours on the Claude API and starts hunting for ways to speed it up. Asked who reads the summaries, the team answers that someone opens them at the monthly review.

Nobody is waiting on this workload, so latency optimization is the wrong workflow. Its purpose is cutting time per completed task, and a shorter run changes nothing for these readers. Some latency levers, such as Fast mode and hedged requests, would also add cost.

The fit is cost optimization, available as `cost-optimize`, together with Batch Processing. The developer should take the summarizing job there. If the same codebase also has an interactive path, such as a tenant chat, that traffic is profiled and reported separately, because one blended number misleads.